A graduate student, Ivan, wants to try a document-answering chatbot with Claude but has no collection of articles. His workaround has been copying web pages into a spreadsheet and cleaning them row by row.

The Claude Cookbook tutorial "How to build a RAG system using Claude and MongoDB" (March 6, 2024) installs two Python libraries on the data side that address this chore. The `datasets` library belongs to the Hugging Face ecosystem and gives access to pre-processed, ready-to-use datasets, which are essential for training, fine-tuning or benchmarking machine learning models. The `pandas` library supplies data structures and methods for data manipulation, processing and analysis; the tutorial imports it as `pd` and uses it to read and combine its tech news files. Both arrive with the notebook's install command:

```
%pip install pymongo datasets pandas anthropic voyageai
```